Kenji owns a specialty tea shop and is careful about how his brand sounds. He likes the idea of an AI drafting his posts and customer emails, but he worries about finding something live under his name that he never read. The Revnu connector, which lets Claude hand marketing and sales work to the Revnu growth agent, puts a step in front of that. Anything to publish, post, launch or send goes to the user's review queue, a list of items awaiting a decision. The user approves each item personally, in the Revnu app inside Claude. For Kenji, a blog article, a social post, an ad campaign or a follow-up message would each wait in that queue for his own approval.